To test a cost dashboard offline, a developer at a mining company needs a realistic mock of the call that lists Claude Enterprise reporting categories. That call is List Project Tag Keys in the Admin API, part of the project tags beta (`ce-project-tags-2026-10-09`).

```json
{
  "data": [
    {
      "type": "project_tag_key",
      "id": "tkey_011CBw5RtN2mKq8sHbYx3LdZ",
      "key": "team",
      "allow_any_value": true,
      "created_at": "2026-11-12T16:40:09Z",
      "archived_at": null
    }
  ],
  "next_page": null
}
```

The `data` array holds one `project_tag_key` object per tag key, which is a category such as `team`. Each object has `id`, `key`, `allow_any_value`, `created_at` and `archived_at`. Beside the array sits `next_page`, shown here as `null`. One response holds up to 20 tag keys unless the request asks for more, so the dashboard shouldn't assume that a default response covers an organization with more than 20.